# Decision Guide: Quality Guidelines or Process Steps for a Claude Prompt

A prompt for Claude can be made specific in two main ways. Quality guidelines list the qualities the output should have, and process steps give the model specific steps to follow. This guide helps pick between them.

**Is the task an ordinary one where the desired result can be described?** Write quality guidelines. They work well for most prompts.

**Does the task fall into one of these groups?** If so, consider adding process steps:

- troubleshooting a hard problem
- making a decision
- critical thinking
- any case where Claude should be forced to take a "wider" view

A request to explain why a sales team's numbers fell 30% last quarter is a case for steps. They can require Claude to examine market conditions, individual performance, organizational changes and customer feedback, which keeps it from settling on the first obvious explanation.

**Do both the reasoning and the finished form matter?** Include both. Professional applications often combine the two in a single prompt.

## Measured results on one task

Claude Academy's Claude with Amazon Bedrock course tested three versions of a prompt that generates a one-day meal plan for an athlete.

| Version | Evaluation score |
|---|---|
| Baseline without guidelines | 3.92 |
| Process steps (calories first, then macros, then timing, and so on) | 7.3 |
| Quality guidelines | 7.86 |

Quality guidelines more than doubled the baseline score, and process steps also brought a significant gain. The guidelines version finished ahead on that meal plan task, and these figures describe that one test.